`WriteSlabAndMedia` is the S3 grant of the ingest role, through which Anthropic writes retained data to an Enterprise Frontier Safeguards (EFS) customer-held Amazon S3 bucket. In the CloudFormation template it allows three actions:

```yaml
- Sid: WriteSlabAndMedia
  Effect: Allow
  Action: ["s3:PutObject", "s3:AbortMultipartUpload", "s3:ListMultipartUploadParts"]
```

They apply under four folders: `slab/`, `media/`, `safeguards-data/slab/` and `safeguards-data/media/`. The folder `slab-manifest/` is not among them. The ingest role also has no permission to get an object or to list the bucket.